To learn which parts of Zoom's CRM sample app (https://github.com/zoom/CRM-Sample) are useful to copy and which show drift, meaning they contradict migration docs or the sample's own files, a developer can read a review bundled with the Zoom plugin for Claude. That plugin is partner-built, helps plan, build and debug Zoom integrations, and lives in Anthropic's knowledge-work-plugins repository on GitHub. The review sits among the references of the plugin's phone skill under the name `crm-sample-validation.md`.